The finance manager of an advisory firm needs to estimate revenue from the bankers' list of live transactions, but the list holds only names. Down the hall, a director running a sale has heard several bidders raise doubts and cannot recall whether the doubts were the same.

Two notes in the deal-tracker skill, part of the investment-banking plugin in Anthropic's anthropics/financial-services repository, cover these needs. The pipeline view, which shows all the deals together, should display deal stage, size and likelihood, a combination the skill calls "useful for revenue forecasting". Size in this skill means expected enterprise value. The skill also says to keep notes on buyer or investor feedback, because "patterns in feedback inform strategy adjustments". With written notes, the director can check whether an objection recurs before changing the approach.